**`description` on a custom tool in the Claude Messages API**

`description` is an optional string on a custom tool definition in the Claude Messages API `tools` array that says what the tool does. It should be as detailed as possible, since the model performs better the more information it has about what the tool is and how to use it. The text is natural language, and it can reinforce important aspects of the tool's input JSON schema, which is given separately in `input_schema`.